**I have a lot of code that waits on one call after another. Am I right that Anthropic's example performance command for Claude Code asks Claude to look for work that could run in parallel?**

Yes. The performance-optimization.md file shown in Anthropic's November 25, 2025 CLAUDE.md guide is a sample custom slash command, meaning a reusable prompt saved as markdown, and it has an "Async & Concurrency" checklist. Two items match your case directly: sequential operations that could run in parallel, and missing `Promise.all()` or concurrent execution patterns. The other three are blocking I/O operations that should be async, synchronous file operations, and unoptimized worker thread usage. That makes five async and concurrency problems the example tells Claude to check.